**Got a `400` deleting a Slack channel from Claude Tag. Where do I look?**

Check the channel removal rules. They belong to the Claude Tag channel and workspace rules, which cover setup, removal, and Enterprise Grid, and they are the reference for a removal request that returns `400`.

While you review them, keep in mind that the API usually refuses a removal while Claude is on in the channel, to protect channels in use.

Other statuses point elsewhere. Requests with the ID of a channel that was already removed return `404`, and other failures are covered by Claude Tag API troubleshooting. The Claude Tag API is in beta and limited to Claude Enterprise organizations.